**No marker is needed on returned reasoning**

Developers writing a tool-use loop for the Claude API sometimes look for a way to flag Claude's reasoning for prompt caching. There is none, and none is required. Send the reasoning back with the tool results, and it is cached together with the rest of the request content, explicit markers or not. Plan for it in token budgets and cost figures, because reading it from cache registers as input tokens. The content in question is the thinking block, which does not accept a `cache_control` marker directly.